**One set of branding rules for the Claude name and logo, or more?**

*Our app will show both Claude buttons. I read the Linked Identity Terms and assumed they cover every use of the logo.*

Each button has its own terms. For the sign-in button of Claude Platform OAuth (beta), the Linked Identity Terms at anthropic.com/legal/linked-identity-terms say how you may use the Claude name and logo. For the Linked billing button, the one labeled "Link your Claude organization", look to the Linked Billing Beta Terms at anthropic.com/legal/linked-billing-terms. The buttons have an identical design, which makes it easy to assume a single document applies. Because your app shows both, read both documents; so far you've covered the sign-in side.